**Q: Our backend is Go, and I can't find a `create` method for memory stores. The Node team asks for their version too.**

In the Go SDK the method is named `New`. For Claude Managed Agents memory stores, the public beta feature that keeps an agent's text documents across sessions, the creation call in each language is:

- Go: `client.Beta.MemoryStores.New(ctx, ...)`
- TypeScript: `client.beta.memoryStores.create({...})`
- Python: `client.beta.memory_stores.create(...)`

Go capitalizes `Beta` and `MemoryStores` and takes `ctx` first. TypeScript uses camelCase `memoryStores` and takes an object. Whichever language creates the store, write its description for the model, because the agent receives that text to learn what the store holds.